Founders, educators and teams who record video often, and who want editing to take minutes rather than hours, are the audience named in one Claude marketplace listing. The listing belongs to Tella, a tool for recording and sharing videos, and it presents these groups as well suited to the Tella connector, the integration that lets users edit Tella videos by chatting with Claude.